Priya maintains a telehealth startup's web front end and has decided to add video calls. She wants ready-made call screens, and she wonders which part of her Claude plugin covers that.

The partner-built Zoom plugin in the anthropics/knowledge-work-plugins repository includes a skill named `ui-toolkit/web`. It is a reference skill for the Zoom Video SDK UI Toolkit, Zoom's prebuilt video interface library. It is meant for use after routing to a web video workflow, when prebuilt React UI is wanted instead of a fully custom Video SDK interface.

Its front matter marks it `user-invocable: false` and lists trigger phrases:

```yaml
name: ui-toolkit/web
user-invocable: false
triggers:
  - "ui toolkit"
  - "zoom ui"
  - "prebuilt video ui"
  - "video conferencing ui"
  - "zoom video ui toolkit"
  - "uitoolkit"
  - "ready-made zoom ui"
```

Priya's wish for ready-made screens is the case the skill's description names.